**Switching models without losing resumption**

A team that changes models and still wants long Claude turns to finish across requests can pick from fourteen IDs. Fable and Mythos contribute `claude-fable-5`, `claude-fable-5-1`, `claude-fable-5-2`, `claude-mythos-5`, `claude-mythos-5-1` and `claude-mythos-5-2`. Sonnet and Haiku add `claude-sonnet-5`, `claude-sonnet-5-5`, `claude-sonnet-5-6` and `claude-haiku-5-5`. Opus supplies `claude-opus-4-8`, `claude-opus-5`, `claude-opus-5-5` and `claude-opus-5-6`. These are the supported models for Resumable Messages, a Claude API beta.